# Worked example: exports and imports on a third-party Claude Desktop deployment

Dana administers a third-party (3P) deployment of Claude Desktop on Windows. She updated the fleet to v2.42304.0 (2026-10-15) and checked three kinds of transfer.

**1. Exporting the configuration.** Dana exported a `.reg` file from the Setup window. Since v2.37337.1 (2026-10-13), that file has written machine policy under `HKEY_LOCAL_MACHINE`, where it previously wrote user policy under `HKEY_CURRENT_USER`. Importing it as exported needs administrator rights. Dana deploys user policy, so she replaced `HKEY_LOCAL_MACHINE` with `HKEY_CURRENT_USER` throughout the file before distributing it.

**2. Exporting sessions.** A colleague opened Settings > Import & export. In v2.42304.0 the session export defaulted to everything instead of the last 30 days, and it listed what the file includes and leaves out. Importing a Claude Desktop export file also started on everything.

**3. Moving between organizations.** Dana's configuration uses `claudeAiImport.automatic3pImport`. One user had switched on an optional plugin from an optional `allowedPluginMarketplaces` entry hosted on GitHub, and the old and new organizations listed the same source. Version 2.42304.0 reinstalled that plugin without asking. The rule covered GitHub, git, and URL entries on any host; earlier it had been limited to the gateway or bootstrap origin. A laptop that had changed organizations before this version received the same treatment at its first launch with it.

One restriction in the release depends on the organization: for those under the HIPAA restriction, Settings › Import no longer offered the third-party app's local MCP servers.